# Decision Guide: Choosing a Sample Size Path in the Clinical Trial Protocol Skill

Step 4 of the clinical-trial-protocol skill in Anthropic's anthropics/healthcare repository gives Claude a set of choices to settle before it estimates how many participants a trial needs.

**Where does the information come from?** The primary endpoint is found in protocol Section 3 (Objectives and Endpoints). The design is found in Section 4 (Study Design), where Claude establishes randomized controlled trial (RCT) versus single-arm and superiority versus non-inferiority.

**Is the endpoint a mean change or score change?** If so, it is continuous. Mean change from baseline in systolic blood pressure is the skill's example.

**Is it a proportion, success rate or response rate?** An endpoint of this kind is binary. Claude asks the user for the expected proportion in the control group and the expected proportion in the treatment group, each written between 0 and 1, so that 60% is entered as 0.60 and 75% as 0.75. It also asks for the study design.

**Is it survival or time to progression?** This makes it a time-to-event endpoint. According to the skill, such endpoints are not commonly primary in Phase 2/3 trials, though they can be. The skill warns that its sample size calculator may not support this type. Claude is told instead to use a pattern-based approach from similar trials and to add a disclaimer.

**Which design applies?** A superiority design aims to show that the intervention is better than control. A non-inferiority design aims to show that it is not worse than control. The user types `superiority` or `noninferiority`, and superiority is the default choice.